**Is strict enum validation safe for Safety Cases API responses?**

*I normally reject anything outside my schema. Can I treat Anthropic's current values as closed sets?*

No, because a strict parser would fail once something new appears. Anthropic can extend the Safety Cases API (beta, part of the Compliance API) in several places: new fields, new `policy_categories` values, new `enforcement_action` types, and new close reasons in `status.reason.type`. Safety Notices, Anthropic's messages about your cases or organization, can gain new kinds in `kind.type` too. Your client should accept whatever it doesn't recognize. For example, a close reason other than `responded`, `window_ended`, or `ended_by_anthropic` shouldn't make the poller discard the Safety Case or stop running.